**`output_config.effort` in place of budgets and off switches**

`output_config.effort` sets how much thinking Claude Opus 5.6, Claude Sonnet 5.6 and Claude Opus 5.5 do in the Claude API. It takes over that job because the alternatives fail on these three models. Thinking is always on, a thinking budget produces a 400, and `thinking: { type: "disabled" }` produces a 400 as well. The `thinking` field can simply be left out:

```typescript
const response = await client.messages.create({
  model: "claude-opus-5-6",
  max_tokens: 16000,
  output_config: { effort: "low" },
  messages: [{ role: "user", content: "What is the capital of France?" }],
});
```